Someone who wants an AI review of a contract, along with a way to talk it over with an attorney, can find the two combined in a single entry in the Claude plugin marketplace. That entry covers business matters as well as personal ones, and it joins automated contract review to attorney consultation. It is the LegalZoom plugin, and the attorneys it connects users to belong to LegalZoom's network.